To avoid repeating a long hostname by hand, an engineer on a theater box-office assistant wrote a little template script that appends the same domain to every entry in her routing table. She would rather delete the script and write plain names like `wiki` and `seats`.

The MCP tunnel proxy, part of MCP tunnels on Claude Platform (research preview), supports this through `tunnel_domain`. Set it to the base domain assigned to the tunnel:

```yaml
tunnel_domain: <tunnel-domain>
routes:
  wiki: http://10.0.4.7:8080
  seats: http://10.0.4.8:8080
```

For each incoming hostname the proxy first looks for an exact match among the `routes` keys. Failing that, it strips the `tunnel_domain` suffix and matches the subdomain that remains. If she leaves `tunnel_domain` empty, short names won't match, because keys must then be exact full hostnames.